Window polling is the Activity Feed consumption pattern in Anthropic's Compliance API that fetches periods bounded by `created_at.gte` and `created_at.lt`. The overlap or reconciliation pass used with window polling, combined with a correctly paginated traversal, is what an integration should rely on to check that an export missed nothing. The amount of activity returned is not a valid test, since some activity types, such as `claude_chat_viewed`, follow each app's loading pattern.